**`thinking-binding-controls-2026-08-01` needs no flag**

`thinking-binding-controls-2026-08-01` is a beta value that the Python script `drop_block_probe.py` always includes when it tests preserved thinking, the check that replayed `thinking` blocks match their conversation. On the Claude API the bare command is therefore sufficient:

```text
python3 shared/preserved-thinking-migration/drop_block_probe.py --self-test --model <the target model id> --yes
```

The `--beta <value>` option exists for a different job, which is adding any other beta that the production requests carry.